Luis is adding buttons to a warehouse bot's order card in Zoom chat. One ships the order, one cancels it, and one closes the card. He wants them to look different from one another and asks what appearance options exist.

According to the Team Chat skill in the partner-built Zoom plugin (Anthropic's knowledge-work-plugins repository), buttons belong to the `actions` component of a Zoom chatbot message card and come in three styles: Primary, Danger and Default. Each button is an item with `text`, `value` and `style`, so the style is chosen per button. Luis can assign a different one to each of his three:

```javascript
{
  type: 'actions',
  items: [
    { text: 'Ship', value: 'ship', style: 'Primary' },
    { text: 'Cancel order', value: 'cancel', style: 'Danger' },
    { text: 'Dismiss', value: 'dismiss', style: 'Default' }
  ]
}
```

The component goes in the `body` array of the message's `content` object.